**Q: I want to get rid of Claude Duet's working notes. I assumed they'd be listed with the rest of my Claude memory in Settings, but I can't find them. I'm on legacy memory.**

They aren't listed there. On the legacy memory experience, the saved memory you open from Settings > Your Claude ("Open" or "Manage" next to Claude's memory), or from Settings > Capabilities ("View and manage memory") in the older layout, doesn't include Claude Duet's working notes. To remove those notes, delete your Claude Duet data. You're on legacy memory if Memory appears in Settings > Capabilities, or if the updated layout shows a "Generate memory from chat history" setting.